A client library maintainer browsing Model Context Protocol (MCP) proposals sees one approved but unmerged, one replaced, and one abandoned by its author. She wants to know which is complete. The `Status` value of each Specification Enhancement Proposal (SEP) answers that.

An `accepted` SEP becomes `final` only when its sponsor, the person acting for the group that backs it, verifies the required artifacts: the specification text, the reference implementation and any required conformance test. The sponsor sets `final`, and the pull request is then merged. The approved but unmerged proposal has not reached that point.

The other two statuses mark different endings. A `final` SEP becomes `superseded` when a newer SEP replaces it, so she should read the newer one. A SEP in `draft` can instead become `withdrawn`, meaning its author withdrew it.